Large usage or cost datasets for a Claude Console organization arrive in pages, so a client loops until it has everything. A first cURL request might look like this:

```bash
curl "https://api.anthropic.com/v1/organizations/usage_report/messages?\
starting_at=2025-01-01T00:00:00Z&\
ending_at=2025-01-31T00:00:00Z&\
limit=7" \
  -H "anthropic-version: 2026-10-21" \
  -H "x-api-key: $ANTHROPIC_ADMIN_KEY"
```

Suppose the response includes `"has_more": true, "next_page": "page_xyz..."`. The next call repeats the query with `limit=7&page=page_xyz...`, and the loop ends when a response reports `has_more` as `false`. The cost endpoint `/v1/organizations/cost_report` follows the same scheme, which is how both endpoints of the legacy Usage and Cost API paginate.